**When Claude Code dies on a remote host mid-task**

Losing Claude Code on an SSH host in the middle of a task no longer needed someone at the keyboard on third-party (3P) deployments after 2026-10-15. Provided the desktop app was still running, it restarted Claude Code and picked the task up again, on every platform. That behavior was the automatic recovery added in Claude Desktop v2.42304.0. For surviving a restart of the app itself, the same version added support in the macOS and Linux apps for SSH sessions that carry on afterward.